`from_file_id` is the constructor name that the Anthropic Rust SDK uses for content blocks that refer to a Files API upload by its ID. It appears on two block types, and the kind of file determines which one to call. `DocumentBlockParam::from_file_id` is for a document such as a PDF. `ImageBlockParam::from_file_id` is for an image. The ID comes from the file object that `client.files().upload(...)` returns.

```rust
let question = MessageParam::user([
    DocumentBlockParam::from_file_id(&file.id).into(),
    ContentBlockParam::text("Summarize this report."),
]);
```

This example uses the document form for an uploaded PDF.